**Why a second model re-caches the whole conversation**

Family trees, census notes and scanned letters pile up in a genealogy assistant's cached chats. When one Claude model refuses a question, the app resends it to another, and the bill for that turn jumps as if nothing had ever been cached.

The jump happens because prompt caches are kept per model. The second model has no copy of the conversation, so the retry writes it all into that model's cache, and writing is priced higher than reading.

Fallback credit, a beta feature of the Messages API, removes this second caching cost. Send the `fallback-credit-2026-07-01` beta on both calls, take the token from the refusal's `stop_details`, and include it in the same request to a permitted fallback model within 5 minutes. What the first model read from its cache is then charged at the read price. Some refusals carry no token.